An agent runs fine for ten turns on Claude Fable 5.2, its harness (the code assembling requests) then adds a line to the system prompt, and the next Messages API call is rejected. Swapping a tool or rewriting a past message would have had the same effect. In each case, thinking blocks that come later in the history than the edit are no longer valid, and rejecting the request is the default behavior. The cause is preserved thinking, which Claude Fable 5.2 uses.